**Q: Logs show `"thinking.type.enabled" is not supported for this model` from Claude Opus 5.5, and a Fable 5.1 job is failing on disabled thinking. What do I change in each?**

On Claude Opus 5.5, that 400 comes from the budget form, `thinking: {type: "enabled", budget_tokens: N}`. Its twin, `"thinking.type.disabled" is not supported for this model. ...`, comes from `{type: "disabled"}`. Both appear at every effort level. Drop the `thinking` parameter and lower `output_config.effort` instead:

```json
{
  "model": "claude-opus-5-5",
  "output_config": {"effort": "low"}
}
```

For the Fable 5.1 job, remove the `thinking` parameter from the Claude API request altogether. Fable 5/5.1/5.2 and Mythos 5/5.1/5.2 all refuse an explicit `{type: "disabled"}` at any effort, and omitting the parameter is the fix for each of them.